Hikers ask a smartwatch companion app about trail conditions, and the replies from the Claude API run long enough to be slow to arrive and tedious to scroll on a tiny screen. The developer wants shorter output for lower latency.

There are two ways to get it. The first works through the prompt: ask Claude directly to be concise, or to reduce its verbosity if the replies remain too long. An instruction such as "answer in 2 sentences" is more effective than a word limit.

The second is the `max_tokens` parameter of the Messages API, which sets a hard limit on the length of the generated response. When a response reaches `max_tokens` tokens, the API cuts it off, perhaps mid-sentence or mid-word, so a hiker could see half of a warning about a washed-out bridge. An app that relies on the cap might need post-processing to handle such endings.